Whether a default retention clock applies to a session transcript depends on which Compliance API endpoint family returns it. No default period applies to transcripts from the remote session endpoints, such as Claude Tag sessions or Cowork running in the cloud. A 6-year default covers transcripts from the local session endpoints, which return sessions run on a user's machine. That figure becomes 30 days under HIPAA readiness, or the organization's custom conversation retention period if a finite one has been set. Both families are limited to Claude Enterprise organizations.